A recruiting tool on Claude Opus 5.6 extracts a graduation year from every résumé. Its prompt says the year may be missing, but the format demands a value. Résumés without one keep failing, and the retry loop repeats them to no effect.

The tool uses structured outputs on the Claude API, which hold the response to a JSON schema. Every possible reply needs a place in that schema, so allow `null` wherever the prompt allows a missing value:

```json
{ "type": ["integer", "null"] }
```

On Claude Opus 5.6 and Claude Sonnet 5.6, output that never matches ends with `stop_reason: "schema_enforcement_failed"`. Resending rarely helps when the input lacks a required value or is a case the schema can't express. The tool should log such a request or pass it to a person, such as a recruiter who can read the résumé.